**I'm new to Claude plugins and like to know what I'm adding. What actually comes inside ANJU Singapore Property Search?**

Two components are included. The first, named Anju, connects to anjuspace.com, which is ANJU's site. The second is called `anju-property-search`. It searches ANJU for Singapore homes to buy or rent and helps the user decide between them. The housing types that `anju-property-search` covers are HDB flats, condos, executive condos and landed houses. Put simply, Anju supplies the connection to the site, and `anju-property-search` is the part concerned with running the home search and helping you choose among the results.